**Letting MCP clients check PKCE support before sign-in begins**

A client that follows the MCP authorization spec can confirm, ahead of the OAuth flow, that an authorization server handles S256 PKCE (the RFC 7636 code challenge mechanism). It does so by reading the server's metadata, which means that supporting the method is only part of the job for someone building a Claude connector: the support must also be advertised. The spec makes this a requirement, and the entry that satisfies it is:

```json
"code_challenge_methods_supported": ["S256"]
```

This line belongs in the metadata of the authorization server that the remote MCP server relies on.